A developer at an e-learning company regularly deletes old sessions of its essay-feedback agents on self-hosted Claude Managed Agents. While browsing the database, he notices that the safety reviews of those sessions are still stored, months later.

That is the default for risk detection, the feature that reviews sessions and flags risky ones. Reviews remain after their session is deleted, and your database keeps them with no expiry.

The setting `risk_detection.retention_age` (environment variable `CMA_RISK_DETECTION__RETENTION_AGE`) sets how long reviews and past checks are kept. It has no default, and with no value nothing gets deleted. To have them removed after some time, he sets it in the server's settings file and applies the change:

```
risk_detection:
  retention_age: 672h
```

The deletion is permanent. On Docker Compose and Kubernetes, the file is where it must be set.